Ask of each backup model: would this exact request, with its settings resolved, be valid if sent straight to that model? The Claude API asks the same question up front, before the first model runs. Passing the check doesn't guarantee a retry, though. A schema can be accepted and still be unenforceable on one of the backups, and then the chain ends before that model: it and all later entries are never attempted, and you receive the refusal. This is how validation works for a `fallbacks` list in the server-side fallback beta.